Fitting a session's conversation history into the context window happens without any setup in one Claude Platform product. There, history is compacted, meaning older context is summarized, and the behavior is always on, so a developer has no opt-in step to perform. That product is Managed Agents. Direct Messages API requests work differently and have to enable threshold compaction (beta) explicitly.